A staff engineer at a logistics company distrusts rollout advice that doesn't say where it came from. His director has forwarded him a document about bringing AI coding tools to every team, and before he spends time on it he asks who supplied the recommendations.

The document is Anthropic's guide on scaling agentic coding across an organization, and its foreword names two origins. One is insight from Anthropic's Applied AI team. The other is the set of lessons learned from Anthropic's customers. Anthropic says it drew on both to assemble the guide's best practices for rolling out agentic coding tools such as Claude Code. The engineer can therefore read the advice as Anthropic's own account, built from what its Applied AI team knows and from what its customers' experience taught.